**Does `is_remote` in the Claude Code Analytics API mean the developer was working from home?**

No, the flag describes the kind of session. `is_remote` is a boolean dimension that is `true` when the usage came from remote Claude Code sessions and `false` when it came from local sessions. It is one of the dimensions that split records, so a developer who used both kinds on the same day gets separate records for each. The endpoint's parameters are `starting_at`, `limit` and `page`, so filter on the flag after fetching. With a response saved as `report.json`, this `jq` command keeps only the remote records:

```bash
jq '.data[] | select(.is_remote == true)' report.json
```